Workspaces on Enterprise Frontier Safeguards (EFS), Anthropic's beta Zero Data Retention offering, don't have to share a bucket on Claude Platform or Claude Platform on AWS. Each one can have its own, and you select a workspace's bucket in the Claude Console. Google Cloud Storage carries a caveat: Anthropic limits the number of buckets and workspaces, so talk to your Anthropic account team first.